**"Or sign in with Claude.ai" on the Claude Desktop welcome screen**

**Or sign in with Claude.ai** lets each Claude Desktop user switch between a cloud provider and Claude Enterprise. To offer it, an administrator keeps the cloud provider keys and `deploymentOrganizationUuid` in the same `HKEY_LOCAL_MACHINE` policy or configuration profile as `importThirdPartyHistoryIntoOrgUUID`, because on Windows Claude reads one policy location. `disableDeploymentModeChooser` must not be set in the policy, the profile, or by the bootstrap server, and `deploymentMode` must be unset or `any`. Cloud provider settings still apply while a user works with the provider. Claude uses some of the same folders on the computer in both modes.